A real estate agent has three home sales heading toward closing and spends much of her week coordinating with the title company on each one. While browsing the Claude marketplace, she finds a plugin with the tagline "Your closings, in conversation" and wants to know whether it is meant for someone in her role or only for title company staff.

The plugin is Qualia Connect, and its listing answers her question. It describes Qualia Connect as the place where real estate agents, lenders and other parties to a closing work with their title company. Agents are named directly, so she is among the people it describes, as are the lenders on her deals. The plugin links an assistant to the user's Connect account, and the listing page offers an "Add to Claude" link.